When Claude needs guidance on organizing parameters, applying seeded randomness or structuring classes in a p5.js sketch, Anthropic's algorithmic-art skill supplies a reference for best practices and code structure. The principles there are meant for building unique algorithms, not for picking ready-made patterns, and the resulting code goes inline in the HTML artifact instead of into separate .js files. The reference is `templates/generator_template.js`, located in the skill's folder in the anthropics/skills repository.